Nineteen tools, all sharing the prefix `gemini_`, give Claude its access to the Gemini digital-asset exchange. Between them they span five areas: market data, prediction markets, networks and assets, the user's account data and authentication status. Names such as `gemini_get_ticker` and `gemini_list_orders` show the pattern. The set of 19 belongs to Gemini MCP, listed as "Gemini" in the Claude plugin marketplace.